**How to create an environment and an agent for Claude Managed Agents in C#**

These steps use the beta methods of the Anthropic C# SDK and assume an existing `client`. Prefer version-controlled definition files synced with `ant apply`. If creation has to happen in code, run the following as a setup step and save both IDs.

1. Create a cloud environment with limited networking. `BetaLimitedNetworkParams` has the optional settings `AllowedHosts`, `AllowPackageManagers` and `AllowMcpServers`. Leave each one unset unless the job requires it.

```csharp
using Anthropic.Models.Beta.Agents;
using Anthropic.Models.Beta.Environments;

var environment = await client.Beta.Environments.Create(new()
{
    Name = "my-dev-env",
    Config = new BetaCloudConfigParams { Networking = new BetaLimitedNetworkParams() },
});
```

2. Build the agent toolset. `DefaultConfig` carries the default permission policy, and `Configs` carries settings for individual tools. This one uses the `auto` policy and disables web fetch and web search.

```csharp
var toolset = new BetaManagedAgentsAgentToolset20260401Params
{
    DefaultConfig = new() { PermissionPolicy = new BetaManagedAgentsAutoPolicy() },
    Configs =
    [
        new BetaManagedAgentsWebFetchToolConfigParams { Enabled = false },
        new BetaManagedAgentsWebSearchToolConfigParams { Enabled = false },
    ],
};
```

3. Create the agent with a name, a model configuration, a system prompt and the toolset.

```csharp
var agent = await client.Beta.Agents.Create(new()
{
    Name = "Coding Assistant",
    Model = new BetaManagedAgentsModelConfigParams { ID = "claude-opus-5-6" },
    System = "You are a helpful coding assistant.",
    Tools = [toolset],
});
```

4. Store `agent.ID` and `environment.ID`. Sessions refer to the two resources by these values.